**Forcing a plugin on or blocking it for an organization**

An administrator who wants a Claude Code plugin on, or off, for all users under a policy, with no way for a personal, project or launch-time setting to reverse it, writes the `enabledPlugins` entry in managed settings. Blocking takes `false`, while force-enabling takes `true`:

```json
{
  "enabledPlugins": {
    "<plugin-id>": true
  }
}
```

This source, called `managed`, sits above the other five in precedence.